**When Claude Tag says a repository isn't configured**

Claude Tag's reply that a repository isn't configured means the GitHub repository wasn't granted for the Slack channel where the request was made. An admin can verify GitHub access to sort this out. After the grant changes, the user should open a fresh thread and name the repository in its first message, for example "@Claude in acme/data-pipeline, ...".